**Sequence: How tres-erp-rule-suggestions Follows Wallets Through Step 1**

Step 1 of the tres-erp-rule-suggestions skill, part of the TRES Finance plugin for Claude Code, gathers an organization's data. Like the skill's validation and rule application, this fetching runs through the tres-finance MCP server, without scripts or database access. The wallet data takes shape in this order.

**First, the connection.** Claude is instructed to confirm that the MCP works and to identify the organization:

```graphql
query { viewer { orgName displayName organizationSettings { calculateCostBasisByInternalAccount costBasisStrategy } } }
```

A missing connection or a mismatched organization means asking the user to reconnect. No CLI argument is needed, since `get_viewer` provides the org name.

**Second, the destination.** Output goes to `data/<org_name>/` in the working directory. `org_info.txt` holds the org name, display name, and cost basis mode. Beside it sit `wallets.txt`, `chart_of_accounts.txt`, `existing_rules.txt`, and the optional `transaction_profile.txt`, which is skipped if the user says so.

**Third, the wallet list.** The query `internalAccount(limit: 500)` fetches `id parentPlatform identifier name tags`, and `offset` pagination applies once `totalCount` is above 500. The file `wallets.txt` opens with `WALLETS (N total):`, followed by lines shaped `<parentPlatform>:<identifier> (<name>) [tags: ...]`.

**Fourth, wallet activity.** When the profile is being built, grouping `subTransaction` by `belongsTo` (limit 500) gives a transaction count per wallet. The `belongsTo` IDs must be cross-referenced with the wallet data to obtain identifiers and names.

**Later in the profile, the cross-tab.** A further query groups by both `belongsTo` and `asset.assetClass.name`, with a limit of 1000, to count each wallet's transactions by asset class.